A single rejection can tell an MCP client both where to find the server's metadata and which permission to request. In the 2026-07-28 Model Context Protocol specification for HTTP authorization, a 401 response with scope guidance looks like this:

```http
HTTP/1.1 401 Unauthorized
WWW-Authenticate: Bearer resource_metadata="https://mcp.example.com/.well-known/oauth-protected-resource",
                         scope="files:read"
```

The URL that leads to the Protected Resource Metadata document is carried by `resource_metadata`, while the needed scope, `files:read` in this case, is carried by `scope`. Both sit in the `WWW-Authenticate` header.